Three kinds of change break a later `thinking` block under preserved thinking on the Claude API: an edit to the `system` prompt, an edit to `tools`, and an edit to any message that precedes the block. Claude Code can locate such edits and repair them. It verifies its work with Messages API requests that are billed normally and that you approve before they are sent. Open the repository where your requests are built and invoke the `claude-api` skill:

```text
/claude-api preserved-thinking-migration
```